**Checking a single sign-on change in Claude for Government**

A new single sign-on configuration in Claude for Government goes live for every member the moment it is saved, and the tenant administrator making the change is not exempt. Saving the **SAML** form replaces an **OIDC** connection, and the reverse is also true, because the two protocols never run together. Should the connection fail, an emailed sign-in link is available to tenant administrators and Primary Owners. To check the new connection with their own account without signing out, the administrator selects **Test sign-in** after saving.